**Q: I'm poking around Anthropic's healthcare repo. Is there an actual protocol template in the clinical trial skill, and what safety topics come after serious adverse event reporting?**

There is. The clinical-trial-protocol skill in the anthropics/healthcare GitHub repository ships with an asset called `FDA-Clinical-Protocol-Template.md`. It is a suggested format for Phase 2 and 3 trials funded by the National Institutes of Health (NIH) and run under an FDA Investigational New Drug (IND) or Investigational Device Exemption (IDE) application. Serious adverse event reporting is numbered 8.3.6. The safety material then proceeds in this order: 8.3.7 Reporting Events to Participants, 8.3.8 Events of Special Interest, 8.3.9 Reporting of Pregnancy, and 8.4 Unanticipated Problems.